A script that drafts product descriptions for Keiko's online shop stops one morning and logs an alarming line:

```text
Your account does not have access to Claude. Please login again or contact your administrator.
```

She starts to suspect that her account was closed. The Claude Code version is worth checking first. Before v2.1.287, this was how the revoked OAuth token message read in non-interactive mode (`-p`) and in the Agent SDK. A revoked token means that the saved login is no longer valid. From v2.1.287 the message names the cause, for example `Failed to authenticate: OAuth token revoked. Please log in again or contact your administrator.` If Keiko's script uses a saved login on an older version, she can run `claude` in the same environment, complete `/login`, and run the script again.